At a hospital supply company, an FP&A analyst named Tomás wants Claude Cowork to turn his variance workbook into executive slides. A colleague recommended adding the Finance plugin first, but an administrator manages plugins at his company and has not made it available yet. Tomás wonders whether he has to wait.

He can start now. The Finance plugin for Claude Cowork is optional for building variance slides, and a prompt that asks for the headline, drivers and outlook pages works without it.

Once his admin makes the plugin available, it is worth adding. It ships with the `/financial-statements` skill and seven other close-week skills as a starting point, and it already knows how to read a variance table and frame it for an executive audience.